**Template Pattern in the skill-creator reference: what is it?**

It is one of two output patterns described in output-patterns.md, a reference file of the skill-creator skill in the anthropics/financial-services repository. The pattern consists of putting a template for the output format inside the skill, so that Claude has a structure to follow when it writes its result. The file's advice is to "Match the level of strictness to your needs." A skill with strict requirements, such as API responses or data formats, gets a template worded to be followed exactly. A skill where adaptation is useful gets a template worded as a default that can be adjusted.